IDC Quanta, the technology intelligence platform from IDC Research (IDC), works wherever a customer already uses Claude. The places Anthropic names include the Claude app on desktop, the Claude app on mobile, Cowork, and the Microsoft Office add-ins. In each of them, an IDC customer can put questions to Claude and get answers that draw on IDC's intelligence.